Lucas maintains a data pipeline written in Python and has lost track of the unfinished notes scattered through it. He wants a script that reads the project and prints an overview of them.

With the Claude Agent SDK for Python, he builds a `ClaudeAgentOptions` object and loops over `query()` inside an async function:

```python
import asyncio

from claude_agent_sdk import ClaudeAgentOptions, ResultMessage, query

async def main():
    options = ClaudeAgentOptions(
        model="claude-sonnet-5",
        allowed_tools=["Read", "Glob", "Grep"],
        max_turns=8,
        cwd="/path/to/repo",
    )

    async for message in query(
        prompt="Summarize the open TODOs in this repo",
        options=options,
    ):
        if isinstance(message, ResultMessage) and not message.is_error:
            print(message.result)

asyncio.run(main())
```

`asyncio.run(main())` starts the function. The `isinstance` test picks out the `ResultMessage`, and `not message.is_error` skips a failed one. `allowed_tools` pre-approves three tools without removing the others, and `max_turns` stops the turn count at 8. Lucas replaces `cwd` with his pipeline's folder.